To fetch the record for a single Claude model, send an HTTP GET request whose path is `/v1/models/` followed by that model's identifier. Asking for `claude-opus-5-5`, for instance, means requesting `/v1/models/claude-opus-5-5`. This operation belongs to the Claude Models API and is called Get a Model. Its path template is written `/v1/models/{model_id}`, and each call covers exactly one model.